The owner of a small moving company asks Claude to sharpen his website. His old pages never say how much a move costs or how far ahead to book, and he wonders whether the rewrite will simply supply numbers that look reasonable.

The honesty rule in the seo-ai-visibility skill, part of Anthropic's small-business plugin, forbids that. The skill's content rewrite guide tells Claude: "Never write a fact the owner has not confirmed." Its reasoning is that rewriting is not inventing. The guide also explains why the rule is needed: specific detail is what makes a page work, and that creates constant pressure to fill gaps with plausible numbers. For the mover, a price or booking window belongs on the page only once he has confirmed it, and the guide tells Claude to ask him for those facts.